Sofia names her terminal tabs by server, such as "staging-db" and "web-01". Whenever she works with Claude Code in one of them, the tab's label changes to describe the conversation, and she keeps renaming tabs by hand.

Claude Code updates the terminal title automatically based on conversation context. Setting `CLAUDE_CODE_DISABLE_TERMINAL_TITLE` to `1` disables those updates:

```bash
export CLAUDE_CODE_DISABLE_TERMINAL_TITLE=1
claude
```

Adding the `export` line to `~/.bashrc` makes it apply to every session.

The variable does two more things she should know about. Claude Code skips the background request to the small/fast model that generates a session title, and it turns off the status reports it sends to the terminal. If Sofia relies on those status reports, she loses them along with the title changes.